**Questions and answers: "13 years to 24 hours: How I used Claude to solve a problem I had no business solving"**

*What is it?*
It is a session of Code with Claude, with a page on claude.com. The title is written in the first person and sets two spans of time against each other, 13 years and 24 hours.

*Who is it about?*
The central figure works at a company that sells cigars wholesale, which hired him for marketing.

*Which tool did he use?*
The session's description names Claude Code.

*What did he accomplish with it?*
By the description's account, he out-shipped his dev agency, meaning that he delivered more than his development agency did. The same account says that the work made him "the most effective engineer his company never hired."

*Why "never hired"?*
He was brought in as a marketing hire, so the company had not recruited him for an engineering role. The title makes a similar point when it speaks of "a problem I had no business solving."

*Does the session cover anything beyond one person's story?*
Yes. It also lays out a four-part framework, which the description presents as something that anyone can borrow. The description gives the number of parts but does not list them.